**`Bash(git * main)` and the wildcard warning in Claude Code**

A Bash allow rule like the one below has its wildcard (`*`) ahead of the subcommand:

```
Bash(git * main)
```

Claude Code 2.1.246, released August 25, 2026, added a warning at startup for allow rules written in this shape. The reason for the warning was how far the wildcard reaches: a rule with `*` in that position also matches options that are inserted before the subcommand, so it can allow commands that its author may not have had in mind.